The Delete Skill endpoint of the Claude API, `DELETE /v1/skills/{skill_id}`, answers a successful call with HTTP status 200 and a JSON body like this one:

```json
{
  "id": "skill_01JAbcdefghijklmnopqrstuvw",
  "skill_id": "skill_01JAbcdefghijklmnopqrstuvw",
  "type": "skill_deleted"
}
```

Here `skill_id` names the Skill that was deleted, `type` is `"skill_deleted"`, and `id` is a deprecated field carrying the same value as `skill_id`.